**Testing, error handling and version control for custom skills**

Testing, Error Handling and Version Control are three of the Claude Cookbook's design principles for custom skills, the expertise packages you build for Claude. Testing means always trying a skill out before it is deployed to production. Error Handling means that the scripts inside the skill deal with edge cases gracefully. Version Control means using Git to track the changes made to the skill.